**Can I turn off the "remember password" option for SSH in Claude Desktop from the Enterprise Admin Console? We're about to move Windows devices to OpenSSH.**

You can turn it off, but not from the console. When the host of an SSH remote session asks for the account password, the sign-in dialog on Windows has a **Remember password for `<host>`** checkbox. The setting that disables saved passwords is `disableSshSavedPasswords`, set to `true`.

Put that key in Claude Code managed settings on the device. Neither the Enterprise Admin Console nor a bootstrap server can deliver it. Set it before devices start to use the OpenSSH client, because the setting doesn't delete passwords that were already saved.